**Seeing bash commands and MCP/skill names in Claude Code telemetry**

Bash commands and MCP/skill names can appear in Claude Code's telemetry when `OTEL_LOG_TOOL_DETAILS=1` is set. That behavior dates from version 2.1.157. With the variable in place, the details are reported under `tool_parameters`, and the telemetry events that carry them are the ones named `tool_decision`.